# Troubleshooting devices during a Claude Desktop on 3P rollout

These entries apply to organizations migrating from Claude Enterprise to Claude Desktop on 3P, where the desktop app uses a third-party cloud provider or gateway for inference.

**It is unclear whether a device has switched to the provider.**
In the app, choose Help > Troubleshooting > Generate Diagnostic Report. Open `deployment-mode.txt` in the exported file. It shows whether the app is in third-party mode.

**The configuration window is read-only on Windows, but an MDM setting seems to have no effect.**
With MDM delivery, the in-app configuration window is expected to open read-only, and admins should confirm that it does. On Windows, however, a misspelled value locks the window too, so the lock alone proves little. Compare each value in the diagnostic report's `managed-config.txt` with the value you set.

**Cowork isn't working on some machines.**
Run the Cowork readiness check on each hardware model in the fleet. Cowork depends on hardware virtualization. Windows devices additionally need the Virtual Machine Platform feature and must use the .msix package, which requires administrator rights to install.

**A user can't import history from a file or a personal account.**
Check whether `allowedOrganizationUuids` is set. With that list in place, import works by sign-in only and only from the organizations listed. Personal accounts are refused, and both file import and import from earlier sessions on the computer are turned off. This is the intended behavior. Decide whether people who used personal accounts for work should bring that history in.

**The import restriction isn't applied on a device.**
Check the app version. `allowedOrganizationUuids` needs Claude Desktop 2.26454.0 or later, and earlier releases ignore the list.